A manual retry loop for Claude API refusals offers more attempts, not a guaranteed answer. The loop sends one request to each model on a list until a model does not refuse. If every listed model declines, the loop finishes with a response whose `stop_reason` is still `"refusal"`. The application then shows the user a message of its own, so the code after the loop needs to handle that case.